**Found `azure-key-vault-role.json` in the archive. Now what?**

That file, in the `iam/` directory, defines the access that a self-hosted Claude Managed Agents server gets on Azure Key Vault. Use it in three steps:

1. Replace `SUBSCRIPTION_ID` in the file.
2. Create a custom role from it.
3. Assign the role, on the key vault, to the identity that the server runs as.

The role covers the whole key vault, so use one that is dedicated to this deployment and has Azure role-based access control. Before you rely on the key vault, check it from where the server runs, with the server's environment. On a host:

```bash
./cma-server validate-store -config /etc/cma-server/config.yaml
```

A passing run ends with a line that says `pass` and exits with code `0`.